**Some of our deployments are in AWS GovCloud and the rest in other AWS regions. Can all of them continue interrupted Claude responses?**

Not the GovCloud ones. Resumable Messages, the feature that continues a stopped Claude turn with a resumption token, is in beta on Amazon Bedrock and is not available in AWS GovCloud.

For the other deployments, look at which API your code calls. On `bedrock-runtime`, Resumable Messages works only through the InvokeModel API, and you can use it with or without streaming. The Converse API doesn't support it, so Converse-based code has to move to InvokeModel for this feature. Requests also need the beta header `resumption-2026-10-08`.